**Choosing a Claude model tier for a multilingual app**

*Every Claude model does multilingual. So how do I choose?*

Compare model tiers and weigh multilingual quality against cost and latency. Anthropic's Models overview is the page for that comparison. The published Global-MMLU results, zero-shot scores on a 42-language extension of the MMLU test set, show how each model holds up across languages. With adaptive thinking at `max` effort, Claude Haiku 5.5 scores 98.1% of its own English result in Spanish and 87.0% in Yoruba, while Claude Opus 5.6 scores 99.6% and 97.2% of its own. Because every figure is relative to the same model's English score, use them to compare languages within a model, not to rank models. Then test with the languages your application needs.